**Since Message Batches are half price, shouldn't I just route everything through them, including our live support chat?**

No, keep the live chat on standard requests. A Message Batch, which sends many requests to the Claude API together at 50% less per request, is meant for cases where your app has hundreds of requests and doesn't need the replies right away. Summarizing a large set of documents, labeling data, and testing a prompt against hundreds of examples all fit well.

A customer in a chat window is waiting for an answer, and a batch reply can take up to 24 hours. Whenever a person is waiting on the reply, send a standard request. Background jobs, such as summarizing last month's support tickets, are the ones to move into a batch.